Adding a rogue certificate authority (CA) and receiving your Claude Enterprise MCP tunnel requests is within reach of a compromised content delivery network (CDN) on Anthropic's data path, and the tunnel's TLS session doesn't block it. Such a CDN has two ways in. It can capture the connect token and setup token in transit, or it can steal a claude.ai session able to create both. That session belongs to an Owner or Primary Owner, and it alone suffices to impersonate your proxy.